`/add-commerce-flow` is the commerce-builder plugin command that adds one shopping or merchant flow to an existing agent by copying its skill, wiring the tools it calls and authoring its first eval cases. The plugin's `/review-commerce-agent` command, which compares an existing agent with the anthropics/commerce-agents reference and converts the rows the user picks, relies on it for gaps in coverage. When the reviewed agent lacks a flow, the review leaves that flow to `/add-commerce-flow`.